Microsoft Ads by Markifact, listed in the Claude marketplace, includes three items. The first is a connector named Markifact, which connects to api.markifact.com. The other two are components named getting-started and microsoft-ads. Of these, getting-started covers how to use the Markifact plugin, and microsoft-ads covers work on Microsoft Advertising (Bing Ads) through Markifact.